`expires_in_seconds` is a form field that you include when uploading a file to the Claude Files API to make the file expire automatically. Its value is an integer number of seconds between 3,600 (1 hour) and 7,776,000 (90 days). The result is an RFC 3339 timestamp, `expires_at`, on file responses made without the `files-api-2025-04-14` beta header; it is `null` for files uploaded without an expiration. Expiration is set once, at upload, and cannot be changed.